**Standalone versus supercharged: two modes of /sprint-planning**

The /sprint-planning skill, in the product-management plugin of Anthropic's knowledge-work-plugins repository, describes its abilities in two tiers. "Standalone" always works and needs no connected tools. "Supercharged" adds abilities only when the relevant tool is connected.

| Area | Standalone (always works) | Supercharged (tool connected) |
|---|---|---|
| Goals | Defines sprint goals and success criteria | No addition listed |
| Capacity | Estimates team capacity, accounting for paid time off (PTO) and meetings | A calendar lets it account for PTO and meetings in capacity |
| Backlog | Scopes and prioritizes backlog items | A project tracker lets it pull the backlog, create the sprint and assign items |
| Dependencies and risks | Identifies both | No addition listed |
| Plan | Generates the sprint plan document | Chat lets it share the plan with the team |

Capacity is the one area where PTO and meetings appear in both tiers. The plan's template records capacity in a table with a row per person, showing available days, allocation in points or hours, and notes such as PTO or on-call. A total row sums the team. Elsewhere in the plan, a single line states planned capacity in points and sprint load in points, with the load also given as a percentage of capacity.

That percentage connects to one of the skill's tips, "Leave buffer". The tip advises planning to 70-80% of capacity rather than filling the sprint completely, and its stated reason is short: "You will get interrupts."